**Q: GKE dropped `v1alpha1` before I migrated my Claude Managed Agents sandboxes. Exact recovery commands?**

Check first that `kubectl api-versions` no longer prints the `v1alpha1` Agent Sandbox API, and do not start until it has gone. Remove `gke.sandboxAPIVersion` from your settings file and leave the other `egress` and `gke` settings as the release has them. Then run these commands in place of the normal migration step, which deletes the warm pool and runs `helm upgrade` on the `cma-sandboxes` chart:

```sh
kubectl -n cma delete sandboxtemplate,sandboxwarmpool cma-sandbox --ignore-not-found
kubectl -n cma delete secret -l owner=helm,name=cma
helm install cma oci://us-docker.pkg.dev/anthropic-public-registry/sandboxes/charts/cma-sandboxes --version <newer version> --namespace cma -f cma-values.yaml --wait
kubectl -n cma rollout restart deployment cma-dispatcher
```

Expect an interruption: no session gets or resumes a sandbox until the commands finish. Afterwards you still need to patch the owner references of the volumes, Secrets, pods and Services that existing sandboxes own, so that they point at `agents.x-k8s.io/v1beta1`.